During a code review, Dana flags every line in a colleague's Go service that prints to the console. She remembers hearing that servers offering tools to an LLM must never print anything to standard output. The colleague points out that this particular server talks to its clients over HTTP.

The colleague is right. For a Model Context Protocol (MCP) server written in Go, the logging rule depends on the transport. In an HTTP-based MCP server, logging to standard output (stdout) is fine, because it doesn't interfere with HTTP responses. The ban Dana remembers belongs to STDIO-based servers. There, `fmt.Println()` and `fmt.Printf()` are forbidden, because writing to stdout corrupts the JSON-RPC messages and breaks the server. Dana can approve the HTTP server's stdout logging, and should keep her objection for any STDIO-based Go server, where `log.Println()` (stderr by default) is the safe choice.